**Why an MCP App opens inside the conversation instead of full screen**

When someone opens an MCP App from an entry point in Claude on the web and sees its UI placed in the conversation, the view, meaning that rendered instance of the UI, lacks support for full-screen display. Claude uses the full screen only for views that support it. Developers who want that presentation for a global entry point, and whose app declares `availableDisplayModes`, need to make sure `fullscreen` is one of the declared modes.